**Q: So here's my situation: my MCP server sends a carefully tuned system prompt with each sampling request, and I figured the client had to hand it to the model word for word. Is that actually promised anywhere?**

It isn't. In the Model Context Protocol's `sampling/createMessage` request, through which a server asks the client to sample an LLM, `systemPrompt` is an optional string holding the system prompt that the server wants to use:

```json
"systemPrompt": "You are a helpful assistant."
```

The client MAY modify that prompt, and it MAY omit it altogether. A conforming client can therefore rewrite or drop your text, so your server can't depend on the model seeing it unchanged. This holds in specification version 2026-07-28, which also deprecates sampling (SEP-2577) while keeping it for at least twelve months.